The Vercel plugin is an entry in the Claude plugin marketplace on claude.com, where it carries the tagline "Build and deploy web apps and agents." It is built for Claude Code and lets a developer deploy applications to Vercel and manage them there without switching to another tool. Its listing names three slash commands for this work: `/deploy`, `/vercel-logs` and `/vercel-setup`.